**A token endpoint or allowed host that Claude Tag always refuses**

Both `allowed_hosts` and `auth.token_endpoint` are subject to a rule of the Claude Tag API, a beta available to Claude Enterprise organizations only: certain hosts can't be reached by any Bundle credential. Anthropic's own hosts are an example. A credential request that names one in either field fails with status `400`, and removing the host from the request is the remedy. In `error.details.error_code`, this refusal appears as `credential_host_not_allowed`.